A freelance web developer named Tomás runs three Claude Code sessions side by side for three clients. He has typed into the wrong terminal twice this week, he keeps a sticky note listing which git branch belongs to which window, and he only guesses at what each session costs.

One feature covers all of these problems: the Claude Code status line, a bar at the bottom of the interface that shows the output of a shell script he configures. It is useful for telling multiple sessions apart, tracking session costs, keeping git branch and status always visible, and monitoring context window usage during work.

The quickest start is the `/statusline` command, which takes a plain description and generates the script:

```text
/statusline show directory, git branch, session cost and context percentage
```

A multi-line layout is possible too, with git information on the first line and a context bar on the second.